**Fixing one screenshot size for a session**

Pick a screenshot size and stick to it when your application drives a browser for Claude. The reason is that a supported model like `claude-haiku-5-5` works out how large the viewport is from the images it receives, and the request's tool entry states no width or height. This applies to the browser use tool, declared as `browser_toolset_20260801`, whose coordinates are pixels of a full-viewport `screenshot`.